**Q: How do I limit Claude Code to running only the hooks that admins have signed off on?**

Set `allowManagedHooksOnly` to `true` in Claude Code managed settings. With that value, only managed and admin-approved hooks run.

```json
{
  "allowManagedHooksOnly": true
}
```

Managed settings are the top-priority configuration source, and user or project settings cannot override them. A Claude Enterprise Owner or Primary Owner can define them in the admin console, or IT can deploy them to devices as `managed-settings.json`. Server-managed settings from the admin console are checked first, and if they deliver any keys, the device settings are ignored entirely.

Two similarly named keys cover other areas: `allowManagedPermissionRulesOnly` for permission rules and `allowManagedMcpServersOnly` for the MCP server allowlist.